# Questions and answers: what Claude receives from an MCP App's app tools

App tools are registered in a view of an MCP App, meaning one rendered instance of its UI in Claude, and Claude calls them to change what the view shows.

**My result has both text and `structuredContent`. Which does Claude read?**
The text. Claude turns to `structuredContent`, as JSON, only when `content` supplies no text whatsoever, so anything Claude needs belongs in a `text` block.

**What if I return an image plus `structuredContent`?**
Claude receives text for the image block, as it does for other non-text block types, and so doesn't read `structuredContent`.

**How much text can a result carry?**
Up to 100,000 characters. Anything longer is cut to the first 100,000, followed by a line noting that the rest was removed. With `structuredContent` longer than the limit, Claude can end up with none of it.

**How long may a tool take?**
It has 45 seconds, excluding the user's approval. A slower tool produces an error result telling Claude that the view didn't respond and the action might have happened. For work that can run longer, start it, return at once, and register a second tool that reports the outcome.

**Why does Claude see no inputs for my tool?**
Check the size of the input schema. The limits are 64 KiB as JSON and 32 levels of nesting. Beyond them, Claude gets an empty object schema for that tool, and **Always allow**, the option that lets Claude run the tool later without asking, is missing from the user's approval prompt.

**Does that prompt appear when my view calls my server?**
No. A view calling its own server's tools through `app.callServerTool` doesn't show the user the prompt.